**After setting `gatewayInternalNetworks`, is there anything to lock down on the gateway side?**

*I declared our public IPv4 block so Claude Code will sign in to our Claude apps gateway, which sits behind a load balancer. Is the client setting enough?*

No. `gatewayInternalNetworks` (Claude Code v2.1.268 or later) governs which gateways `/login` accepts, and a trusted gateway can push settings that run commands on developer machines. Protect the gateway itself in three ways:

- Keep it unreachable from outside your network with firewall or load balancer rules.
- Set the gateway's `access_control.allow_cidrs` to the same blocks you declared.
- If your load balancer or ingress belongs in `listen.trusted_proxies`, list it there as well. Otherwise the gateway matches `allow_cidrs` against the frontend's own address rather than the developer's.